The `organization_id` query parameter of List Plugin Shares (`GET /v1/organizations/plugins/{plugin_id}/shares`, in the Claude API's Plugins API for Claude Enterprise organizations) is restricted by key. Unless the key is a `read:org_audit` or `read:compliance_org_data` key created for all of a parent organization's linked organizations, it may pass only its own organization's ID, and naming another organization returns 404. For a key that has no organization of its own, `organization_id` must be sent on every request.